**Creating or evaluating an ADR with Claude**

When an engineering team wants to write up an architecture decision, or wants an assessment of a record that already exists, the document in question is an architecture decision record (ADR). Claude has a skill for both jobs, writing a new ADR and evaluating one. That skill is `/architecture`, and it comes with the Engineering plugin, which Claude Cowork users can add.